Retiring a single credential while keeping its Claude Managed Agents vault means calling `POST /v1/vaults/{id}/credentials/{id}/archive` or `DELETE /v1/vaults/{id}/credentials/{id}` on Claude Platform on AWS. The words "archive" and "delete" suggest `ArchiveVault` and `DeleteVault`, but those IAM actions apply only to the vault itself, through `POST /v1/vaults/{id}/archive` and `DELETE /v1/vaults/{id}`. Both credential calls need the action that also authorizes `POST /v1/vaults/{id}/credentials` and `POST /v1/vaults/{id}/credentials/{id}`. That action is `UpdateVault`.